`curl: (35) TLS connect error` during a Claude Code install means the TLS handshake failed. Other errors with the same meaning include:

- `schannel: next InitializeSecurityContext failed`
- `Could not create SSL/TLS secure channel`, from PowerShell
- `Could not establish trust relationship for the SSL/TLS secure channel`, from PowerShell

The Windows errors `CRYPT_E_NO_REVOCATION_CHECK` and `CRYPT_E_REVOCATION_OFFLINE` call for a separate fix, since they mean the network blocks the certificate revocation lookup.